Suppose a member of a usage-based Claude Enterprise organization opens Settings > Usage and finds this month's spend, their spend limit, and their signed-in devices, but no hourly view, no comparison with last week, no daily spend, and nothing about products, models, or skills. That reduced page matches what users get once the organization has turned off the Member analytics toggle, which applies organization-wide.